During a company-wide code freeze, Svetlana, who manages developer tools for a retailer, wants Claude's pull request reviews halted everywhere. She was about to remove repositories one by one and add them back later. Claude's Code Review has a single switch that saves that work. An Owner or Claude Ship admin opens **Organization settings > Claude Ship** on claude.ai and turns off the switch under **Review**. The repository list stays, so Svetlana can turn the switch back on when the freeze ends. One source of cost can remain: with that switch off, a Claude Approvals policy can still start billed reviews. To stop them she changes the policy or turns off Approvals, and Code Review's spend limit applies to them.